The setup checklist for a property-management assistant has one ticked box: "enable big background jobs." Tenants' one-off questions and a landlord's request to review every lease in a large portfolio go to the same agent, and nothing in its instructions tells it which request deserves the heavy treatment.

The checklist is half complete. Dynamic workflows in Claude Managed Agents, which let an agent run many agents in phases as a background workflow run, are set up in two parts. The first is the setting on the agent:

```
multiagent: {type: "multiagent_20261001", workflows: {type: "enabled"}}
```

The second is a line in the agent's system prompt that says when to start a run. For this product, the developer might write:

```
Start a workflow run when asked to review leases across a whole portfolio.
```

Both parts go into the agent configuration, where `system` is a top-level field.